**Q: I blocked a whole directory with `denyRead` in Claude Code's sandbox. I assume that's all-or-nothing, so I can't let commands read one path inside it?**

You can make an exception. `sandbox.filesystem.allowRead` re-opens reading inside a region that `sandbox.filesystem.denyRead` blocks. It also re-opens reading inside a region that the sandbox hides by default. The key is valid in user, project, local, and managed settings files.

An organization can restrict this, though. With `sandbox.filesystem.allowManagedReadPathsOnly`, Claude Code honors `allowRead` entries only from managed settings, which are the settings the organization deploys, so an entry in your own `~/.claude/settings.json` or `.claude/settings.json` would not count. That restricting key is itself managed-only.